An online bookshop's catalog tool burns through its Claude Max API credits in two weeks. It sends everything to one model, repeats a long style guide in each call, and writes nightly product descriptions as though a customer were waiting.

Monthly Claude API cost depends mainly on which model is chosen and how often the application runs. Three Claude Platform options reduce credit use here:

- **Model choice:** pick a model that fits each task, treating short genre labels and full descriptions as separate decisions.
- **Prompt caching:** use it for repeated context, such as the style guide.
- **Message Batches API:** send work that doesn't need an immediate response through it, at 50 percent less cost. The nightly descriptions qualify.

The developer can follow the results on the Cost page in the Claude Console.